`workspace:developer` is the scope an access token needs to create and manage user profiles, the per-customer records that attribute Claude API traffic. The token must be for the organization that serves your end customers and can come, for example, from Workload Identity Federation. The credential also needs the developer role or higher. An Admin API key isn't required. Sending a user profile's ID has a lower bar: any credential from that organization that can call the Messages API works.